Anthropic's article "How Anthropic enables self-service data analytics with Claude" (June 3, 2026) identifies three failure modes that account for an overwhelming majority of inaccurate responses from analytics agents. They are concept-to-entity ambiguity, in which the agent cannot choose the right fields for a question; data staleness, in which assets and agent knowledge go out of date; and retrieval failure, in which the agent does not find information that may be present in the data model.